**Q: Claude Code on WSL2 can't see my JetBrains IDE. Which fix should I try first, and how do I get the IP range it needs?**

Start by allowing WSL2 traffic through Windows Firewall. That is the recommended fix, because it leaves your current WSL2 networking mode as it is. The firewall rule needs your WSL2 subnet, which you derive from the WSL2 IP address. Inside the WSL shell, run:

```bash
hostname -I
```

Keep the first two segments of the address and append `.0.0/16`. An address of `172.21.123.45` gives the subnet `172.21.0.0/16`. You then use that range in an inbound TCP rule created from an Administrator PowerShell, and restart both the IDE and Claude Code.